After creating a Workload Identity Federation rule for a Claude Platform MCP tunnel (research preview), note its `fdrl_...` ID and find your organization's UUID. Anthropic's Helm chart uses these two identifiers for programmatic access to the Tunnels API. In `values.yaml`, the organization UUID belongs in `api.wif.organizationId` and the rule ID in `api.wif.federationRuleId`:

```yaml
api:
  wif:
    federationRuleId: "fdrl_..."
    organizationId: "00000000-0000-0000-0000-000000000000"
```